**Questions and answers: customizing tool results in PHP, Ruby and Rust**

The tool runner is a beta Claude SDK helper that runs the tools Claude requests and returns their output as `tool_result` blocks. These answers cover adding `cache_control`, the marker for prompt caching.

**In PHP, can I change the block that the runner generates?**
No callback exists for that. Build your own array for every `\Anthropic\Beta\Messages\BetaToolUseBlock` in `$message->content` while iterating `foreach ($runner as $message)`. With `$searchDocuments` as the tool:

```php
$toolResults[] = [
    'type' => 'tool_result',
    'tool_use_id' => $block->id,
    'content' => $searchDocuments->run($block->input),
    'cache_control' => ['type' => 'ephemeral'],
];
```

Then supply the assistant turn and the results together:

```php
$runner->pushMessages(
    ['role' => 'assistant', 'content' => $message->content],
    ['role' => 'user', 'content' => $toolResults],
);
```

**Will the PHP runner also append its own version?**
It will not. The push marks the state as mutated, so auto-append is skipped for that turn.

**What should PHP code do on a turn without a tool call?**
It should push nothing. Unchanged state lets the loop exit.

**Does Ruby need the same manual construction?**
Ruby results are already appended, so you edit them. After `message = runner.next_message`, breaking if it is nil, read `runner.params[:messages].last`. If its `:role` is `:user` and its `:content` is an Array, assign `block[:cache_control] = {type: "ephemeral"}` to each block whose `:type` is `:tool_result`. Leave the loop when `message.stop_reason != :tool_use`.

**And in Rust?**
The Rust SDK includes no tool runner. Write the manual loop, in which your code handles tool calls, tool results and conversation management.